The file `04-protocol-operations.md` is the operations and statistics step (Step 4) of the clinical-trial-protocol skill in Anthropic's anthropics/healthcare GitHub repository. Among its instructions, it has Claude write four operational parts of a trial protocol, each with a set length: 10.10 Protocol Deviations at 30 lines, 10.11 Publication and Data Sharing Policy at 40 lines, 10.12 Conflict of Interest Policy at 30 lines, and 10.13 Additional Considerations at 20-40 lines. Any protocol the skill produces is preliminary only and does not constitute FDA or Institutional Review Board (IRB) determination or approval.